**Is the NodeLocal DNSCache conflict only a GKE thing?**

*We self-host Claude Managed Agents on a non-Google Kubernetes cluster. I heard node DNS breaks `closed` mode on GKE. Are we exempt?*

No cluster type is exempt. With `egress.mode: closed`, a sandbox won't start if it can reach a DNS server on its own node, and NodeLocal DNSCache is one such server. The cache can also answer at the cluster DNS address. Turn it off, or on Azure Kubernetes Service (AKS) turn off LocalDNS. If `cma-values.yaml` has a `gke.dns` value, update it to match the new setup. AKS also has its own requirements for `closed` mode, which you must meet first.